Route names on a Claude Enterprise MCP tunnel are part of the connector URL, and one that has an underscore can produce `tls handshake failed` in the proxy log for each request. A wildcard certificate doesn't cover an underscore. The repair takes three steps: rename the route using hyphens, apply the change, and add the connector with the new URL. The last step is needed because the connector URL changes along with the route name.